Amazon Bedrock, Amazon Bedrock (bedrock-runtime), Claude Models on Google Cloud (Google managed), and Microsoft Foundry all support parallel tool use through the Messages API. The feature means that a single Claude response can contain several `tool_use` blocks, each requesting a tool call. Its status on these four platforms is Available rather than Beta, and it covers all models.